**Decision guide: choices in Claude Code, as taught in "Claude Code: Foundations"**

Anthropic's webinar "Claude Code: Foundations" spends one hour moving from a cold install to a fixed bug, then to teaching Claude a codebase's rules, and then to showing how teams scale one agent into a fleet. Several practical choices come up along that path. This guide pairs each situation with what the webinar teaches.

| Situation | What the webinar teaches |
|---|---|
| The strategy should be checked before anything is executed | Use plan mode |
| The job is planning | Choose Opus |
| The job is daily execution | Choose Sonnet |
| Claude Code should connect to an existing system | Connect via MCP |
| Needs are growing beyond solo one-off tasks | Move to parallel agent teams |

**Reviewing first.** Plan mode is the Claude Code feature for looking over the strategy ahead of execution. The webinar introduces it early, as part of handing Claude Code a first task.

**Picking a model.** Anthropic's webinar page frames this as choosing "the right model for the job." It pairs Opus with planning and Sonnet with daily execution, and it names the two by family without giving version numbers.

**Reaching other systems.** MCP is the route that the webinar page gives for linking Claude Code to what a team already runs. Its listed examples are Jira, GitHub and internal databases.

**Adding agents.** The shift from solo one-off tasks to parallel agent teams is tied to a condition: the webinar presents it as a move to make as needs grow.